**How do I know which organization I'm editing?**

*I'm a new tenant admin on Claude for Government and I look after several organizations. I'm nervous about changing something in the wrong place. Does the Admin Console tell me where a change will land?*

Yes, look at the page you're on. Claude for Government release 2026.09.03.1 improved the Admin Console for tenant admins who manage several organizations, so that every page shows which organization or tenant your changes apply to. Read that indicator before you save, and you can confirm whether you're changing a particular organization or the tenant itself.